**Troubleshooting: Claude Code telemetry stays off after you set the variable to `0`**

*Symptom.* You once opted out of telemetry or error reporting in Claude Code. You changed the value to `0` to reverse that, and nothing came back on.

```bash
export DISABLE_TELEMETRY=0
export DISABLE_ERROR_REPORTING=false
claude
```

*Cause.* Most on/off variables in Claude Code respect `0`, but these two are exceptions. `DISABLE_TELEMETRY` and `DISABLE_ERROR_REPORTING` react to any non-empty value, so `1`, `0` and `false` all mean "opt out".

*Fix.* Remove the variables instead of changing their values:

```bash
unset DISABLE_TELEMETRY
unset DISABLE_ERROR_REPORTING
claude
```

If they live under the `env` key of a `settings.json` file, delete the lines and relaunch `claude`, because a removal does not reach a session that is already running.

*Still opted out of telemetry?* Look for `DO_NOT_TRACK`, a convention shared by many developer CLIs that Claude Code honors. With the value `1` it has the same effect as `DISABLE_TELEMETRY`. It is parsed as a standard boolean, so here `0` really does leave telemetry on.

*Related symptom: feature flags are not being fetched.* Both `DISABLE_TELEMETRY` and `DO_NOT_TRACK=1` also switch off feature-flag fetching. Two further variables target that fetching directly. `DISABLE_GROWTHBOOK=1` does so in Claude Code v2.1.124 or later and continues to work. Its successor, `CLAUDE_CODE_DISABLE_FEATURE_FLAGS`, needs v2.1.319 or later and is the name to use unless a machine on v2.1.318 or earlier reads the same configuration. Check all four names when feature-flag fetching is unexpectedly off.